**Our CI runs every vault credential through the OAuth validation endpoint. Can the new `wag` ones go in the same job?**

Leave them out. The Claude Managed Agents validation endpoint for OAuth credentials can't test a `wag` credential, the type used for workload authorization grants (beta, self-hosted deployments), and it answers with a `400` error. That error says nothing about whether the grant works.

Grants are verified with real sessions. Start one with only the grant's vault, ask for an MCP tool and look for an `agent.mcp_tool_result` event. Then repeat with no vault, with an agent that the authorization server doesn't know, and with a scope that the agent can't have.